# How to change one region's storage bucket for Claude on Google Cloud's Agent Platform

Suppose a Google Cloud project uses Claude on Google Cloud's Agent Platform in several regions, and the storage bucket for just one of them has to change. Two beta endpoints in the Claude API cover the job. Both work on the project's data controls, and `{project_number}` in the path stands for the project.

**1. Look at the current settings.** Call the endpoint named Get Google-Managed Project Data Controls:

```
GET /v1/organizations/providers/google/projects/{project_number}/data_controls
```

The response shows the encryption keys and storage buckets the project has for Claude on the Agent Platform, together with the status of each region.

**2. Send only the change.** Call Update Google-Managed Project Data Controls, which has an identical path but takes `POST`:

```
POST /v1/organizations/providers/google/projects/{project_number}/data_controls
```

Include the region whose bucket is changing. The other regions do not need to be repeated, because any control or region missing from the request keeps its existing setting.

**3. Read the settings again.** Repeating the `GET` call returns the project's keys, buckets and per-region status after the update.

The same `POST` endpoint serves other edits as well. It can set a different encryption key for a region instead of a different bucket, and it can switch a control on or off. In each case the rule about omissions applies: whatever the request does not mention is left unchanged.